`ANTHROPIC_AWS_API_KEY` supplies the Anthropic CLI (`ant`, 1.42.0 or later) with an API key generated in the AWS Console, used for Claude Platform on AWS in place of SigV4 signing. The key can also be piped to `--aws-api-key-stdin`. An AWS API key is one of three things that select AWS, alongside the workspace ID and `--aws-region`. Setting only `AWS_REGION` does not select it.

```sh
export ANTHROPIC_AWS_API_KEY="your-aws-console-key"
```